**Q: If I pick "Skip all approvals" in Claude in Chrome, there's still a safety filter reviewing each step in the background, right?**

No. That describes "Automatically approve," where Claude in Chrome reviews each action for safety and blocks what it determines to be unsafe. In "Skip all approvals" (Skip, formerly "Act without asking"), Claude doesn't pause to ask you and nothing checks its actions automatically. A connector tool you've set to "Always ask" is the exception: Claude is built to ask before each use of it, though a scheduled task may finish without it.

Use Skip only when you completely trust every action, connector, file, app and anything else involved in the task. Claude in Chrome is available on the paid Pro, Max, Ultra, Team and Enterprise plans.